Whether an organization has customer-managed encryption keys decides how it replaces forced tool calls when leaving Claude Mythos 5 for Claude Mythos 5.2. Without such keys, there are two options: JSON outputs, or `strict: true` tools plus an explicit instruction under `auto`. With them, both strict tool use and JSON outputs are unavailable, which leaves `auto`, the instruction, and application-side validation of the input. In every case the old `tool_choice` values `any` and `tool` have to go.